Lesson plans, activities, planning notes and reusable instructional resources are examples of classroom-ready materials that a teacher can send from Claude into MagicSchool, then open and edit there at a later time. This import is done by the MagicSchool Connector (MagicSchool AI on the Claude marketplace), and it is possible once the teacher's organization has enabled that connector.